**Trying to fully automate key rotation: issue a fresh Claude API key, deploy it, retire the old one. I can't find the Admin API call that issues the new key. Am I missing it?**

You aren't missing anything, because the Admin API can't create API keys. New keys are created in the Claude Console (https://platform.claude.com/). For keys that already exist, the Admin API supports three operations: reading them, renaming them, and changing their status. Your rotation process therefore needs a step where someone creates the replacement key in the Console. A script can handle other parts through the Admin API, such as auditing each key's `expires_at` value to see what's due for rotation, renaming keys to keep them identifiable, and changing the old key's status after the switch.